`ccr_agent_proxy_provisioning_link_submitted` is the Claude Compliance API activity type for a teammate submitting a credential through an agent proxy provisioning link, the one-time link that an organization owner generates. The submission creates two things: the credential, which holds a secret that the Claude Code agent proxy injects into requests, and a rule in the disabled state. No traffic uses the credential until an organization owner enables it. This event covers the link-mediated lifecycle, and the credential separately emits `ccr_agent_proxy_credential_created` in the GET `/v1/compliance/activities` feed.